# Timeline: from placeholder secret to first session on Vercel

The Vercel self-hosted sandbox demo in Anthropic's claude-quickstarts repository is deployed twice before its first test. This is the order of events once `ant apply .` has created the environment and demo agent.

**First deploy.** In `vercel/`, run `npm install` and `vercel link`, add `ANTHROPIC_ENVIRONMENT_ID`, `ANTHROPIC_ENVIRONMENT_KEY` and a placeholder `ANTHROPIC_WEBHOOK_SECRET` through `vercel env add`, and finish with `vercel deploy --prod`.

**Registration.** In the Console under Manage -> Webhooks, register `https://<project>.vercel.app/api/webhook` for `session.status_run_started`, using the workspace that holds the environment. The Console issues a `whsec_...` secret.

**Second deploy.** Swap the placeholder for that secret:

```sh
vercel env rm ANTHROPIC_WEBHOOK_SECRET production
vercel env add ANTHROPIC_WEBHOOK_SECRET production
vercel deploy --prod
```

**Test session.** From the `vercel/` directory, look up both IDs in `claude-lock.json`, where each resource is listed under the file that declares it:

```sh
lock=../webhook-demo/claude-lock.json
agent=$(jq -r '.resources["./agents/webhook-demo.md"].id' "$lock")
environment=$(jq -r '.resources["./environments/webhook-demo.yaml"].id' "$lock")
ant beta:sessions create --agent "$agent" --environment-id "$environment" \
  --initial-event '{type: user.message, content: [{type: text, text: "Which tools do you have? Try each one."}]}'
vercel logs <project>.vercel.app
```

**Delivery.** The webhook reaches the Vercel Function `api/webhook.ts`, which verifies it using `client.beta.webhooks.unwrap()` and drains the work queue. It acks the claimed session, creates a Vercel Sandbox, uploads `runner/runner.mjs`, and starts that runner detached. The log shows:

```
[webhook] event=session.status_run_started session_id=...
[webhook] acked work=... session=... sandbox=sbx_... (created)
```

**First 30 seconds of the runner.** For this window the function mirrors the runner's output into its own log, so `vercel logs` reveals a crash on start. The Sandbox's own `[runner]` lines appear in the project's Observability -> Sandboxes tab.